**Domain removals. Logged? Which field has the name?**

They are logged. The Claude Compliance API activity feed (`GET /v1/compliance/activities`) records a removed organization domain as the activity type `org_domain_removed`, returned as an `OrgDomainRemoved` object. The name is in `domain`, which gives the email domain taken off the organization, such as "example.com". That field is optional and nullable, so code that reads it should cope with an absent or null value.

The record also has an `actor`, plus optional `id`, `created_at`, `organization_id` and `organization_uuid` fields. Filter for removals alone like this:

```
GET /v1/compliance/activities?activity_types[]=org_domain_removed
```